Users looking through downloaded Claude data for an artifact's text, files, comments, earlier versions, or the files uploaded to it may find only a link. Alongside each link there can be a title, description, type, dates, view counts, and the number of people it is shared with. Because the rollout is still under way, some exports may continue to hold artifact contents until the change arrives. This links-only format is how the Claude data export lists artifacts.